**Lead and worker agents in Claude Managed Agents (beta)**

The lead/worker setup lowers the cost of multiagent research in Claude Managed Agents. A worker such as "Web researcher" runs on `claude-haiku-5-5` and handles the reading-heavy work. A lead on `claude-opus-5-6` plans, verifies and synthesizes. Both come from the same Python SDK call, shown here without tools or the delegation block:

```python
worker = client.beta.agents.create(
    name="Web researcher",
    model="claude-haiku-5-5",
    system="Answer exactly the question you are given.",
)
lead = client.beta.agents.create(
    name="Research lead",
    model="claude-opus-5-6",
    system="Plan the work.",
)
```

The lead also needs a `multiagent` block that lists `worker.id` before it can delegate to the worker.